**Briefing: observed Android details for Zoom Meeting SDK apps built with React Native**

Teams that build a Zoom meeting experience in React Native may consult the partner-built Zoom plugin for Claude, found in the GitHub repository anthropics/knowledge-work-plugins. The plugin helps choose a Zoom surface, shape implementations, debug failures, and route to Zoom references. In its React Native Meeting SDK skill, the Android setup notes record three details under the label "Other observed setup details". One concerns the build, and two concern how the React Native layer passes values to the SDK.

On the build side, the notes report a Java/Kotlin target of 17 in the SDK sample. That number describes the sample project, and the plugin presents it as an observation to check, since it advises always verifying against the app's own React Native/Gradle/Kotlin compatibility matrix, the set of versions of those tools that work together in a given app.

On the configuration side, the first observation is about the wrapper, the React Native layer around the Zoom Meeting SDK. According to the plugin, it maps many of the flags belonging to two option types, `JoinMeetingOptions` and `StartMeetingOptions`. The notes say many flags rather than all of them.

The remaining observation concerns timing. The native bridge, which connects React Native code to native Android code, is the component that consumes the `language` setting, and the plugin says that this happens during `updateMeetingSetting`.